A finance partner reviewing a proposal for engineering automation asks for numbers on time saved, both overall and for a typical customer. Anthropic's case study on Factory has figures for Factory's Droids, the Claude-powered systems that automate tasks such as code review and ticket implementation. Factory estimated that it had saved approximately 550,000 hours of development time across all of its customers. On average, each organization saved about 2,300 hours, which translated to a 20% reduction in development cycle time. The 550,000 hours are Factory's own estimate and cover every customer combined, so the per-organization average of about 2,300 hours is the figure that describes a single company.